No sub-feature of Claude Managed Agents (beta) has a separate path to HIPAA eligibility. An agent that only searches files with the built-in `glob` and `grep` tools is in the same position as one that uses all eight tools of the agent toolset, the product's set of built-in tools. The reason is a single product-wide status, "Not eligible" for HIPAA, which applies to all Managed Agents sub-features.